A ticket asking for a brand-new AWS account is half written. The engineer behind a cinema chain's shift-handover assistant believes the current account is spoiled, since a sister company once linked it to Anthropic.

He can keep the account. His Amazon S3 bucket failed the `already_registered` check on the Admin API activate request for External Storage, the customer-owned storage of Enterprise Frontier Safeguards (beta). When another organization has used the AWS account, he first confirms that he deployed Anthropic's setup file for this bucket, then calls activate again.

If the check fails a second time, he picks a new bucket name, gives that bucket a key and roles of its own, and registers it. The same route applies when no other organization has used the account. A new bucket that fails in the same way is something to report to the Anthropic account team.